# Decision guide: picking a Claude model for fast mode by price

Fast mode delivers up to 2.5x higher output tokens per second at premium pricing. In the Claude Messages API, a request opts in with `speed: "fast"`. Work through these questions in order.

**1. Can the workload use fast mode at all?** Jobs sent through the Batch API cannot, and neither can a Priority Tier commitment. If either describes the workload, plan on standard speed.

**2. Who sets the price?** On Claude Models on Google Cloud (Google managed), Google Cloud sets fast mode prices, so the table below does not apply there.

**3. Which price band fits the budget?** MTok means one million tokens.

| Model | Input (USD / MTok) | Output (USD / MTok) |
| --- | --- | --- |
| Claude Opus 5.6 | $8 | $40 |
| Claude Opus 5.5 | $8 | $40 |
| Claude Opus 5 | $10 | $50 |
| Claude Fable 5.2 | $16 | $80 |
| Claude Mythos 5.2 | $16 | $80 |

Fable 5.2 and Mythos 5.2 share one price, exactly double that of Opus 5.5 and Opus 5.6. Opus 5 sits between the two groups, and its fast mode is in research preview, with access through your account manager. Opus 5.6 has fast mode on Claude Models on Google Cloud (Anthropic managed) and Claude Models on Google Cloud (Google managed).

**4. Do long prompts fall outside fast mode pricing?** They do not. Fast mode is priced as a multiplier on standard rates, and the multiplier holds over the full context window, including requests above 200k input tokens.